**Take-home problem with model answer: an invoice template on disk**

*Problem.* Using the Python SDK for the Claude API, have Claude create a PDF invoice template with a pre-built Agent Skill (packaged expertise that Anthropic provides for document tasks). Then show how to save the result, assuming that `client` exists and that a separate step reads the file ID from the response. Justify your choices.

*Model answer, request.*

```python
response = client.messages.create(
    model="claude-opus-5-6",
    max_tokens=16000,
    container={"skills": [{"type": "anthropic", "skill_id": "pdf", "version": "latest"}]},
    messages=[{"role": "user", "content": "Generate a PDF invoice template"}],
    tools=[{"type": "code_execution_20260521", "name": "code_execution"}],
)
```

*Model answer, saving.*

```python
file_id = None
# the extraction step sets file_id when the response references a file

if file_id:
    file_content = client.files.download(file_id=file_id)
    file_content.write_to_file("invoice_template.pdf")
```

*Marking notes.*

- **Placement of the Skill (2 points).** Skills are specified through the Messages API's `container` parameter. The `skills` list inside it determines which Skills Claude can use, with one object per Skill.
- **Model (2 points).** Credit goes to an answer that says the model must support the code execution tool. The pairing of `claude-opus-5-6` and `max_tokens=16000` matches Anthropic's introductory examples.
- **Tools (2 points).** The code execution tool has to be present, because Skills require it.
- **Download (2 points).** `client.files.download(file_id=file_id)` retrieves the file through the Files API. Saving is a second call, `write_to_file`, made on the object that the download returns.
- **Guard (2 points).** Starting `file_id` at `None` and wrapping the download in `if file_id:` means that the download is attempted only when an ID was found.